Two length caps govern what Claude can send when it searches for tools in the Claude API: 500 characters and 200 characters. The larger figure is the maximum for BM25 queries, and the smaller one is the maximum for regular expression (regex) patterns. Both caps belong to the tool search tool, which matches the input against tool names, descriptions, argument names and argument descriptions.